**What does a candidate have to clear before an offer made with the job-post-builder template holds?**

The offer letter template in the job-post-builder skill of Anthropic's Small Business plugin lists four contingencies under the heading Conditions of Employment. The first is successful completion of a background check, and the second is satisfactory reference checks. Each of those two is deleted if it does not apply. The third is verification of the candidate's legal right to work, with a `[COUNTRY/JURISDICTION]` field for the relevant place. The fourth is that the candidate executes the company's standard Confidentiality and Intellectual Property Agreement, which is either enclosed with the letter or provided separately.